**What does "CLM" mean in Humach's setup, and who built it?**

CLM stands for Custom Language Model. Humach, a customer experience solutions provider, developed a CLM framework together with Innovative Solutions, an AWS Premier Tier Services partner. The framework is designed for Humach-specific and customer-specific interactions. It is powered by Claude in Amazon Bedrock, and it integrates a range of AI functions into mAI Pilot, Humach's customer experience platform. Those functions include a Digital Voice Agent and Live Agent Assistance.